**Can Claude add animations to my page, or is it limited to static layouts?**

My portfolio looks fine but feels lifeless when I scroll through it.

**Answer:** Static layouts aren't the limit. Claude can write HTML, CSS and JavaScript that add functional behavior to a webpage, including hover effects, scroll animations, and interactive elements that respond to what a visitor does. Describe the behavior and how strong it should be in a follow-up message:

```
Add hover effects on the project cards, like a subtle shift or border change.
When I scroll to a section, have the heading fade in slightly. Nothing flashy.
```

Claude writes the code for these interactions, so you only need to describe them in ordinary language.